**Q: Using Claude on Google Cloud's Vertex AI. Which model for embeddings?**

The Claude Academy course on Claude with Google Cloud's Vertex AI uses `text-embedding-005`. It is a specialized embedding model, meaning that it turns text into a list of numbers representing the text's meaning. A separate model is needed because Claude can't generate embeddings directly. In Python, the name is passed as the `model` argument in the Google GenAI SDK:

```python
from google import genai

client = genai.Client(
    project="YOUR_PROJECT_ID",
    location="global",
    vertexai=True
)

response = client.models.embed_content(
    model="text-embedding-005",
    contents="I'm very happy today!"
)
```

Embeddings made this way are the foundation for semantic search in a RAG (retrieval-augmented generation) system.